**Q: How does month-end-prep check that payroll in the books is right, and does it matter which payroll provider we use?**

The month-end-prep skill in Anthropic's Small Business plugin treats Gusto and QuickBooks Payroll as peers, so either can feed the check. Step 5a of the skill reads the month's payroll totals from whichever of the two is connected. It then runs a cross-check: net pay plus employer taxes plus contractor wages, compared against the ledger's payroll expense lines for the same month. In the skill's example output, the difference between the two sides is reported as a delta with an explanation, in that case a 28 March payroll run that was posted to April.